**`BetaCompact20260112Edit`: compaction in the Claude C# SDK (beta)**

`BetaCompact20260112Edit` is the context-management edit that turns on compaction, a beta feature of the Claude API, in the Anthropic C# SDK. It goes in the `Edits` list of a `BetaContextManagementConfig`, which is assigned to `ContextManagement` on the beta `MessageCreateParams`. The same request lists `"compact-2026-01-12"` in `Betas` and is sent with `client.Beta.Messages.Create`, which returns a `BetaMessage`.

```csharp
using Anthropic.Models.Beta.Messages;

var betaParams = new MessageCreateParams
{
    Model = "claude-opus-5-6",
    MaxTokens = 16000,
    Betas = ["compact-2026-01-12"],
    ContextManagement = new BetaContextManagementConfig
    {
        Edits = [new BetaCompact20260112Edit()],
    },
    Messages = messages,
};
BetaMessage resp = await client.Beta.Messages.Create(betaParams);
```